**Cache-heavy app here. Will cached reads cost the same once I go from Claude Sonnet 5 to Claude Sonnet 5.6, given both charge $2 for input?**

They'll cost half as much. A prompt cache read is priced as a share of the base input price, and the share depends on the model:

- **10%:** Claude Sonnet 5
- **5%:** Claude Opus 5.6, Claude Opus 5.5, Claude Sonnet 5.6, Claude Sonnet 5.5
- **2.5%:** Claude Fable 5.2, Claude Mythos 5.2, Claude Fable 5.1, Claude Mythos 5.1

With a $2 base, Claude Sonnet 5 reads cost $0.20 per million tokens, and Claude Sonnet 5.6 reads come to $0.10. No one percentage holds across all Claude models, so look up the rate each time you switch.